When you set file permissions for Claude Code's self-hosted Agent Proxy, two rules apply. First, no account other than the proxy's own should be able to read the file that holds the Agent Proxy key. Second, the proxy's account must be able to read each file that a proxy setting names. If you use the optional secrets file, set with `SELF_HOSTED_AGENT_PROXY_SECRETS_FILE`, that second rule extends to every `file:` path listed in it.